Anthropic-schema tools on the Claude API are tools whose schemas Anthropic publishes and whose execution the application handles. There are five:

- `memory` manages scratchpad memory.
- `bash` runs shell commands.
- `text_editor` edits files.
- `computer` controls a desktop.
- `browser` controls a browser.

Execution is identical to that of user-defined tools, whose schemas the developer writes. The response contains a `tool_use` block, the application's code runs the operation, and the application sends back a `tool_result`.